Amara manages a mixed fleet: designers on Macs, backend engineers on Ubuntu, and a few analysts on Windows. Before she confines Claude Code's shell commands everywhere, she wants to know what each kind of machine needs.

The feature is Bash sandboxing, which has the operating system limit where Claude's shell commands can write and which websites and servers they can reach. Its requirements differ by platform:

- **macOS**: it runs with nothing to install.
- **Linux and WSL2**: install the `bubblewrap` and `socat` packages. On Ubuntu, check whether an AppArmor profile for bubblewrap is needed.
- **Windows**: it runs only in WSL2, not on native Windows.

The Macs are ready as they are. The Ubuntu machines need both packages and the AppArmor check. The Windows analysts get sandboxing only if they run Claude Code in WSL2 with those same two packages installed.